**`NewBetaTextBlock` inside `NewBetaUserMessage` inside `Messages`**

`anthropic.NewBetaTextBlock` turns a string into a text block, and `anthropic.NewBetaUserMessage` makes a user turn from that block. Nested and placed in a `[]anthropic.BetaMessageParam` slice, they form the opening turn for the beta tool runner of the Anthropic Go SDK. The slice is assigned to `Messages` in `anthropic.BetaMessageNewParams`.

```go
Messages: []anthropic.BetaMessageParam{
    anthropic.NewBetaUserMessage(anthropic.NewBetaTextBlock("What's the weather in Paris?")),
},
```

Both helpers and the slice's element type have `Beta` in their names.